# How Code in Claude Desktop on 3P connects over SSH

Code, the part of Claude Desktop on 3P where Claude writes and runs code, can run sessions on SSH hosts. Two managed-configuration keys decide how it connects. One picks the engine and the other picks the program.

**The engine.** `sshTransport` ("SSH connection engine", an enum since version 1.52386.0) accepts `auto`, `system-openssh` or `builtin`. The choice is between the OpenSSH `ssh` program on the device and the SSH library built into the app. Leaving the key unset, or choosing `auto`, normally means OpenSSH. Windows devices are the exception: a host that was already reached with the built-in library stays on it. An administrator who wants one engine for every host sets `system-openssh` or `builtin`. Under `system-openssh`, the OpenSSH client's own Kerberos, certificate and `ssh_config` support applies.

**The program.** `sshClientPath` ("SSH client program", a string since version 1.46388.1) holds the absolute path of the OpenSSH `ssh` program. When it is unset, the app takes the first `ssh` on the user's PATH. When it is set, the app never substitutes a different `ssh`, so a missing program makes SSH sessions fail. Deliver the key only to devices where the program exists.

**Versions and fallbacks.** The program must be OpenSSH 7.6 or newer, and on Windows it must be an `.exe`. Windows normally needs Microsoft OpenSSH (Win32-OpenSSH) 9.4 or newer. Two rules bring in the built-in library on Windows:

- Without that newer client, the library connects if `sshTransport` is unset or `auto`.
- With `system-openssh`, the library is used if `sshClientPath` is unset and Windows has no usable client.